If an image must keep its original pixels at 1920x1080 px or 2000x1500 px, the model matters. Claude Opus 5.6 processes them unresized, for 2,691 and 3,888 visual tokens (28×28-pixel patches), and only cuts 3840x2160 px down to 2576x1449 px, hitting its 4,784-token cap. Claude Haiku 4.5 reduces the three to 1456x819 px (1,560 tokens), 1269x952 px (1,564 tokens) and 1456x819 px (1,560 tokens). The first behavior is the high-resolution tier of Claude 4.7 and later models; the second is the standard tier.